The `stop_reason.type` of a `session.status_idle` event tells a Claude Managed Agents client whether its stream loop continues. Only `requires_action` means to keep reading, because the agent is waiting on a client-side event. The loop breaks on `end_turn` (normal completion) and on `retries_exhausted` (terminal failure). It also breaks on `budget_reached`, the pause at the spend cap, unless the client intends to change or remove the session's `budget`. On a self-hosted sandbox, a `requires_action` idle with no pending call to answer signals a failed worker and should be surfaced.